**Q: I do open source work from forks all the time. Why does Claude Code's auto mode balk when Claude tries to fork a project or add a remote?**

The classifier model that reviews actions in auto mode wants the external target to come from you. By default it blocks changing where pushes go with `git remote set-url` or `git remote add`, unless you named the new remote. It likewise blocks forking with `gh repo fork`, opening a pull request against a different repository or organization, and pushing to a third-party repository, unless you named that external target.

State the repository or remote in your request. Keep in mind that the classifier trusts the remotes configured when the session started, and a remote added or repointed during the session isn't trusted.